Claude Design grew out of an insight that Anthropic product designer Nate Parrott says he stumbled onto: "Claude is really good with HTML." Although HTML is usually thought of as the format for websites, Parrott regards it as a rich, interactive visual medium, because anything that can be made in a slide deck, a video file or a PDF can also be made in a web page. He prompted Claude to produce HTML and gave it a split-view interface, with chat on the left and output on the right.